**I switched models. Am I on the new API version now?**

*To migrate our C# project to `2026-10-21`, I changed our requests to `Model = Model.ClaudeOpus5_6` and left the package alone. Done?*

Not yet. The `Model` property in `MessageCreateParams` selects the model, while the Claude API version comes from the major version of the Anthropic C# SDK that you have installed. With the package unchanged, your requests still use the API version that was current when your major version was released.

The migration needs a major-version upgrade of the `Anthropic` package to 13.0.0, the first SDK version that uses `2026-10-21`. Anthropic's guide "Migrating to API version 2026-10-21" explains how to carry out that upgrade, so read it before you bump the package reference.